Work done in the Claude Science desktop app can still be brought into Claude after access to that app has ended, because the files are stored on the user's own computer or server. Bringing them over uploads a copy to the Claude account without disturbing the originals. To do it, the user opens claude.ai/move-claude-science on the device where the app was used and chooses the work to add. Team and Enterprise users may first need their admin to set the process up.